# Scheduled agents compared with command agents in Claude for Legal

Agents in Anthropic's Claude for Legal repository (anthropics/claude-for-legal) start in one of two ways. Most are run with a single slash command, and some are scheduled agents. Four plugins show the contrast.

| Plugin | Scheduled agent | An agent run by command |
|---|---|---|
| `product-legal` | Launch Watcher | "Is this a problem?" Triage, `/product-legal:is-this-a-problem` |
| `regulatory-legal` | Reg Feed Watcher | On-demand Reg Check, `/regulatory-legal:reg-feed-watcher` |
| `ip-legal` | IP Renewal Watcher | IP Portfolio Tracker, `/ip-legal:portfolio` |
| `litigation-legal` | Docket Watcher | Claim Chart Builder, `/litigation-legal:claim-chart` |

Each of these scheduled agents works from one body of information. Launch Watcher follows the launch tracker for upcoming launches that need legal review. Reg Feed Watcher polls regulatory feeds and writes the Monday-morning digest. IP Renewal Watcher draws a deadline report from the IP portfolio register, and Docket Watcher monitors court dockets for filings and deadlines.

The command agents act on request. The "Is this a problem?" Triage answers the quick Slack question fast by pattern-matching the user's calibration. The IP Portfolio Tracker deals with registrations, renewals, maintenance fees and use declarations. The Claim Chart Builder lays out a claim chart element by element, for either a patent or a civil cause of action.

The regulatory pair is the closest match, because both agents check regulatory feeds. The command `/regulatory-legal:reg-feed-watcher` belongs to the On-demand Reg Check, which checks immediately and reports what is new since the last check. Both kinds of agent produce drafts for attorney review.